The developer experience group at a retailer has written several in-house Claude Code plugins and passes them around as zip files in chat. Samuel, who leads the group, wants one shared home for them on the company's self-hosted GitHub.

A plugin marketplace fits: Claude Code lets an organization on a Team or Enterprise plan host one on its GitHub Enterprise Server (GHES) instance to distribute internal tooling. Samuel builds the repository with the same structure as a marketplace hosted on github.com, since the two are identical. What changes is installation. How it works, and whose credentials it uses, depends on where the marketplace is added: the Claude Code CLI and desktop, managed settings, claude.ai organization plugin settings, claude.ai user settings, or cloud sessions. Samuel picks the surface before telling colleagues what access they need.